The captions tool at a wildlife photography archive runs under a service account in production. A staff engineer now wants to iterate on prompts from his own workstation, and his workaround so far has been redeploying after each wording change.

Claude Models on Google Cloud (Anthropic managed) can be called with a personal Google account once that account holds `roles/claude.user` on the project. This IAM role allows sending messages and counting tokens, among other things. To check which project gcloud is pointed at, he runs `gcloud config get-value project`. Then he adds the binding, swapping in the real project ID and his Google account's email address:

```bash
gcloud projects add-iam-policy-binding my-project-id \
  --member="user:you@example.com" \
  --role="roles/claude.user"
```

Running this command takes permission to change the project's IAM policy. For local calls he also needs Application Default Credentials for his account and the workspace ID.